Helen manages the Claude for Government deployment for a public health department and wants a backup. The person she trusts is an analyst with an ordinary member role, and she isn't sure he will even appear as a candidate.

He will. Helen should make him a tenant administrator, which gives access to the tenant admin portal, and the search for new administrators includes everyone in the tenant with an active account, whatever role they hold. On the Admins page, she goes to the **Add admin** section and begins typing his name or email address. She picks him from the results, clicks **Grant admin** and confirms.